A pull request for a language-school chatbot says "customer tagging verified: all test calls succeeded." The reviewer asks what, exactly, was verified.

Not much, as it turns out. The tag is a Claude API user profile ID, the `uprof_` value sent in the `anthropic-user-profile-id` header to attribute a request to one end customer. The response doesn't repeat that ID, so success is no proof that it arrived. A code path the developer missed can leave the ID out, and a proxy or gateway between the chatbot and the API can drop the header.

Real evidence comes from a separate check. One is to send a request with a malformed ID such as `not-a-profile` and the same request with a real ID: a `400` followed by a success shows the API reads the ID on that path.